**Will a Claude Managed Agents stream replay what happened before I connected? If it does, the order of my Java calls shouldn't matter.**

It won't, so the order does matter. The stream carries only events that occur after it opens. If you send the message first, anything emitted before you connect never arrives on that stream. Call `streamStreaming(session.id())` first, and only then send the `BetaManagedAgentsUserMessageEventParams`, whose text you set through `.addTextContent("...")`:

```java
try (var stream = client.beta().sessions().events().streamStreaming(session.id())) {
    // the stream is open, so now send
    client.beta().sessions().events().send(session.id(), EventSendParams.builder()
        .addEvent(BetaManagedAgentsUserMessageEventParams.builder()
            .addTextContent("Review the auth module")
            .build())
        .build());
    // read events from stream
}
```

Past events are available separately from `client.beta().sessions().events().list(session.id())`.